Six step files cover a subagent migration. Taking inventory and assigning verdicts is `00-audit.md`, and scoring today's system with reused, extended or newly built evals is `01-baseline.md`. Merging two subagents that always run together falls to `02-merge.md`, while `03-fold.md` turns a subagent into a skill and tools. For a subagent worth keeping, `04-as-tool.md` calls it as a tool with a structured result. Prompt shrinking, skill pruning and ownership sit in `05-upkeep.md`. A brief `SKILL.md` points to them one at a time, as the entry point of the single-agent-loop skill in Anthropic's single agent loop kit.